**A code review question: does this tool loop need to exist?**

A reviewer sees a pull request that checks for the `tool_use` stop reason, runs each tool, formats the results for the Claude Messages API and adds retry logic. In most use cases all of that can be replaced with far less code, because an SDK feature already does each job. The reviewer should first ask whether any tool is async, meaning its call may outlast a response. If none is, the feature to recommend is the SDK tool runner. If one is, the runner cannot handle it, and a loop built for async tools is required.